A subtitle-localization pipeline translates film scripts with Claude Sonnet 5.5. Its maintainer wants a model to set terminology strategy partway through each job and would like that model to come from the Sonnet family too.

The advisor tool handles this on the Claude API's Messages API, in beta under the header `advisor-tool-2026-03-01`. The executor in the top-level `model` field does the work, and it consults the advisor named in the tool definition.

Two Sonnet models can advise a Sonnet 5.5 executor: Sonnet 5.6 (`claude-sonnet-5-6`) and Sonnet 5.5 (`claude-sonnet-5-5`). The other accepted advisors are Mythos and Fable 5.2, 5.1 and 5, plus Opus 5.6, Opus 5.5 and Opus 5, which makes eleven. No Opus 4.x model is accepted. An invalid pair yields a `400 invalid_request_error`.

```json
{
  "model": "claude-sonnet-5-5",
  "tools": [
    {"type": "advisor_20260301", "name": "advisor", "model": "claude-sonnet-5-6"}
  ]
}
```